**Q: What can the assistant do on Discord through the Claude Code Discord plugin, and does the person messaging get any sign that it's busy?**

The plugin gives the assistant five tools. `reply` sends to a channel, `react` adds an emoji reaction to a message, `edit_message` changes a message the bot sent earlier, `fetch_messages` pulls recent channel history, and `download_attachment` retrieves the attachments of a given message.

The person on Discord does get a sign. Inbound messages automatically trigger a typing indicator, so Discord shows "botname is typing…" while the assistant works on its response.